**Short-term vs. long-term Bedrock tokens: how long does each live?**

*The Amazon Bedrock console offers both. Lifetimes, please.*

These are the two types of bearer token (Amazon Bedrock API key) for calling Claude in Amazon Bedrock without signing requests.

A short-term token has two limits, and the earlier one wins: 12 hours, or the end of the AWS session that generated it. If that session ends three hours after you create the token, the token lasts three hours.

A long-term token stays valid until its expiration date. One that has no expiration date never expires. AWS recommends long-term tokens only for exploration.

Both types belong to the least preferred authentication path, since AWS recommends signing with temporary AWS credentials whenever possible.